Compliance with two Anthropic documents is required of each plugin that appears in Anthropic's directory, the listing from which people add plugins on claude.ai for chat, Cowork, and Claude Code. Meeting only one of them is not enough. The first is the Anthropic Software Directory Terms, and the second is the Anthropic Software Directory Policy, both published on support.claude.com.